**When does the Claude plugin directory actually check my plugin? Before I submit or after?**

Both. Before the Claude plugin directory lists a plugin, its developer portal examines the plugin's files at two separate points. The first is validation, which you start yourself by selecting the **Validate** button in the plugin submission form at claude.ai/directory/manage. That happens before anything is submitted, and it gives you a report of findings to work through. The second is a scan, which runs once you have submitted the plugin. The scan looks at the plugin's files again and adds a security scan. Use validation to find and fix problems early, and expect the scan to follow after submission.